`ant '@completion' pwsh` produces the PowerShell completion script for the `ant` CLI, the command-line tool for the Claude API. Here `@completion` is written in single quotes and the shell's name is given as `pwsh`. The first command below loads completion, and the second makes it persist across sessions by appending the script to `$PROFILE`:

```powershell
ant '@completion' pwsh | Out-String | Invoke-Expression
ant '@completion' pwsh >> $PROFILE
```